**Two things I'd like to control on a Claude trace destination: how much detail each span carries, and skipping one noisy test workspace. Which settings?**

Both are set per OpenTelemetry destination in the Claude Console. For detail, use **Span content** in the **Traces** section, which is either **Metadata only** or **Full content**. For scope, use **Workspaces**, which determines the workspaces whose spans the destination receives. Its options are **All**, **Selected** and **All except**. Dropping a single test workspace while keeping the rest is a job for **All except**; **Selected** suits the opposite case, where you name just the workspaces to include.